**The working indicator and checklist in Claude Tag**

The working indicator appears at the bottom of a Slack thread when Claude Tag picks up a task. For a multi-step task, Claude also provides a checklist and updates it as the work proceeds. A quiet thread under the indicator means Claude is working, not stuck. Long tasks can take a minute or more before the first reply arrives.